**How is Omni Analytics supposed to make agents more efficient?**

Through reuse. Omni Analytics, an AI analytics platform listed in the Claude Marketplace, says that Claude reuses the metrics and joins defined in your Omni semantic model instead of compiling every query from scratch. The semantic model is Omni's governed description of an organization's data. A metric there is a defined measure, and a join is a defined way of combining tables. When those definitions already exist, Claude can build a query from them and does not have to work them out again for each question. Omni lists this benefit under the heading "Increase agent efficiency."